Two thousand web searches in a Claude Managed Agents session count as $20 against its budget, and five hours of running time count as a further $0.40. Those figures follow from the public rates of $10 per 1,000 searches and $0.08 per hour. Token usage is added on top, priced for each served model at that model's own list price. The platform keeps this sum up to date continuously, calls it the session's list cost, and measures the session budget against it.